Priya builds a tutoring site in React with a Zoom meeting embedded in each lesson page. She wants the page to react when the connection changes or someone joins, and to stop listening once the component goes away.

The `zoom-meeting-sdk-web-component-view` skill, part of the partner-built Zoom plugin in the anthropics/knowledge-work-plugins repository, shows a pattern for Zoom Meeting SDK Web Component View. The client lives in a ref. A `useEffect` with an empty dependency array returns early if that ref is null, subscribes with `on()`, and returns a cleanup function that calls `off()` with the same handler functions.

```tsx
useEffect(() => {
  if (!clientRef.current) return;

  const handleConnectionChange = (payload: any) => {
    if (payload.state === 'Connected') {
      setIsJoined(true);
    } else if (payload.state === 'Closed') {
      setIsJoined(false);
    }
  };
  const handleUserAdded = (payload: any) => {
    console.log('Users joined:', payload);
  };

  clientRef.current.on('connection-change', handleConnectionChange);
  clientRef.current.on('user-added', handleUserAdded);

  return () => {
    clientRef.current?.off('connection-change', handleConnectionChange);
    clientRef.current?.off('user-added', handleUserAdded);
  };
}, []);
```